An associate in a bank's mergers group has a target, a likely buyer and a one-line argument for the deal. He needs valuation work turned into slides in the bank's branding.

The `pitch-agent` template in Anthropic's anthropics/financial-services repository is made for this. It belongs to the investment-banking vertical and turns comps (comparable companies), precedents and an LBO (leveraged buyout analysis) into a branded pitch deck. Deployed as a Claude Managed Agent, it takes a steering event, the instruction sent to its session, in this form:

```
Build pitch book: <target> / <acquirer>, thesis: <text>
```

Three leaf workers, the subagents under the main agent, share the job: researcher, modeler and deck-writer. Only deck-writer has the `Write` tool. The deck is draft analyst work, and Anthropic states that every output is staged for human sign-off by a qualified professional.